**What does "The block is bound to a different conversation" mean on the Claude API?**

*My agent loop started getting a 400 that says a thinking block is bound to a different conversation. It's definitely the same conversation. Where do I even look?*

That 400 `invalid_request_error` means a `thinking` block you sent back failed the Claude API's prefix check. The prefix here is the request content that comes ahead of the block. To diagnose the failure, take three things from the failing request: `system`, `tools`, and the messages before the block. Compare each one with what you sent on the request where the model produced that block. A difference in any of the three is your suspect, so diff the system prompt and tool definitions as carefully as the message history.